The Features overview on Claude Platform is where a developer browses all Claude capabilities. Tools, context management and structured outputs are among them, and the full set extends beyond those three. It is suggested as further exploration for developers who have sent a first request to the Claude API and are comfortable with the basics of the Messages API.